# Troubleshooting Claude Science viewers

These entries cover the interactive viewers that Claude Science opens beside a chat in Claude on a computer.

**A gene search in the single-cell map finds nothing.**
Selecting **Gene** and searching shows where a gene is active, but only for genes in the map. Ask Claude to add the missing gene. To learn which genes mark a cell type, and how many cells it has, select the cell type's name.

**The Heatmap view can't be used for my comparison.**
**Heatmap** shows the top genes' levels in each sample and needs your counts, so attach them. The gene expression viewer's other views are **Volcano** (size of change and strength of evidence, with cutoffs you can drag), **Genes** (fold change and adjusted p-value) and **Pathways** (related genes that change together). Search for a gene to follow it across views.

**My saved protein scene disappeared.**
Views stored through **Scenes**, then **Save scene**, are temporary, and reloading the page loses them. They are for returning to a view while you explore. Chain style and color are set under **Properties**.

**A `.cif` file won't convert to PDB.**
The route is to open the protein's `.cif` file that Claude sent in your chat, select **Download**, then **PDB**. It works for structures of up to 35,000 atoms and requires Claude Science on a paid plan.

**My molecule edit wasn't saved in a shared chat.**
Normally you open the molecule file, select **Edit**, draw, then select **Done** and **Save** so that Claude saves it. In a shared chat, **Done** adds the drawing to your message, and you then ask Claude to save it.